A developer at a game studio knows the group he wants to configure as "Tools Programmers", but the call that stores Claude Code rules for a group asks for an identifier. He also assumes his script will need two credentials, one for the lookup and one for the write.

In `POST /v1/organizations/claude_code/managed_settings/rbac_groups/{rbac_group_id}`, the path parameter `rbac_group_id` is the RBAC Group's ID. It starts with the prefix `rbac_group_`, as in `rbac_group_012rppKaSVsmTo6NqRDXQXNF`, and he gets it from the RBAC Groups API.

One credential is enough. A single organization-level Admin API key can hold both `read:rbac_groups` and `write:claude_code_managed_settings`, so the script can look up the ID and write the settings with it. The Claude Code Managed Settings API is in beta, limited to Claude Enterprise organizations, and requires the header `anthropic-beta: ce-claude-code-managed-settings-2026-10-06`.